Variance, in the quote-build skill of the Claude for Manufacturing plugin, compares an operation's hours across rungs, the ranked kinds of evidence on its hours ladder. The highest available rung is the basis. Wherever two or more rungs exist, the skill computes (other − basis) ÷ basis in code, once for setup and once for run, and places each result in the figures block. Any variance above the threshold is flagged. The threshold is the `Variance flag threshold` in the Plant context block, or 15% labelled "default threshold, not plant-set" if the plant has set none.